How well a model turns a user's creative intent into concrete editing actions is what Descript scores under its "Do What I Asked" criterion. When the video editing company ran its own internal tests over 100+ real-world cases, one model led the other leading frontier models by a margin of 13–23% on intent adherence, with corresponding advantages on quality. By Descript's measurement, that model was Claude Opus 4.6.